**Row 6: the Look into verdict with no waiting period**

Row 6 of the decision table in the Compliance API's Security posture daily check applies when all of these hold:

- The newest stored activity is `attested`, `changed`, or `renewed` with `completed`.
- Its `created_at` is later than your first run for the organization.
- On the first run that compares it, `attestation` is `null` and `status` is `failed` with a `current_value`.

Flag it for review immediately, since the Security posture page may be presenting a failing check as Passed.